Billing clients for AI-assisted work is guesswork at a civil-engineering practice, where a developer asks engineers at month's end which job each Claude Code or Cowork session belonged to.

Tags remove the asking. In eligible Claude Enterprise organizations, users can put tags, such as a cost code, on a local Claude Code or Cowork session, provided the session isn't in a claude.ai project. The Compliance API then reports them on the session object:

```json
"tags": {
  "cost_code": "CC-4410"
}
```

All three local session endpoints include this `tags` object: the list at `/v1/compliance/apps/sessions/local`, the single-session retrieve, and the messages endpoint, where it sits in the `session` envelope. Its format matches a chat's `tags` object. Grouping list results by `tags.cost_code` produces the per-job breakdown without downloading any transcripts.